In Claude Managed Agents (beta), the `session.status_idle` event can arrive before the session's output files are visible through the Files API. The files the agent wrote need roughly 1 to 3 seconds to be indexed, and only then do they appear in `files.list`. Python code that gets an empty result should call the method again once or twice:

```python
import time

for attempt in range(3):  # the first call plus two retries
    files = client.beta.files.list(
        scope_id=session.id,
        betas=["managed-agents-2026-04-01"],
    )
    if files.data:
        break
    time.sleep(2)
```